"Timeout" on a Claude API OpenTelemetry destination means the OTLP endpoint didn't respond in time. The endpoint has 5 seconds to finish the TLS handshake and 5 seconds to send response headers, and a delivery ends after 10 seconds in total. Two related errors are "TLS failure", which signals a TLS problem such as one with the endpoint's certificate, and "Connection failure", which means the API couldn't connect to the endpoint.